**Code review: enabling agent identity in a Compose deployment**

*Pull request:* turn on agent identity, the signed tokens that name each agent, for our self-hosted Claude Managed Agents server on Docker Compose. The proposed settings section:

```yaml
agent_identity:
  issuer: https://cma.example.com/keys/
  key_file: ./agent-identity/signing-key.pem
  direct:
    audiences:
      - audience: mcp-gateway
        urls:
          - https://mcp-gateway.example.com
```

**`issuer`.** `cma.example.com` is our Managed Agents server, and it doesn't serve public keys at the paths receivers fetch. The value also has a path and a trailing slash, and neither is allowed. Use a bare `https://` URL on a hostname we can keep. A static web host will do.

**`key_file`.** Set it to `/run/cma-server/agent-identity/signing-key.pem`.

**`audience`.** Each one names a single receiver and is written as an `https://` URL. The `urls` entry is fine: it lists URL prefixes of MCP servers that may get a token for this audience.

```yaml
agent_identity:
  issuer: https://agents.example.com
  key_file: /run/cma-server/agent-identity/signing-key.pem
  direct:
    audiences:
      - audience: https://mcp-gateway.example.com
        urls:
          - https://mcp-gateway.example.com
```

**Missing setting.** The gateway's hostname also belongs in `mcp.allowed_hostnames`.

**`docker-compose.yml`.** You correctly deleted `volumes: *server_mounts` from `cma-server` and uncommented the `volumes:` block beneath it. We customized `x-server-mounts` earlier, though, and the service no longer reads that list, so make the same change in the block.

**Deploy notes.** Our archive has a `compose` directory, so add `mv agent-identity compose/agent-identity`. Then add `sudo chown -R root:root agent-identity`, run from the directory that holds `agent-identity`. Only Docker Desktop on macOS and rootless Docker are exempt, and our hosts use neither.